**The Compliance API shows no saved instructions for a user who swears she saved some this morning. Is the endpoint lagging?**

It may be withholding them. The Compliance API's user preferences endpoint, which is in beta, has held back some members' saved instructions since January 5, 2027. Those affected are some of the members who were part of a domain claim, or who started moving their personal account's data into an organization. Through the endpoint, such a member looks as if they have no instructions at all, and saving new instructions later doesn't change that. If your user falls into either group, an empty result from this endpoint isn't proof that she has nothing saved.